**Q: I'm streaming a Claude API response that uses a tool, and I parse the JSON in every event as it arrives. It keeps failing. Isn't each chunk supposed to be valid JSON?**

No, the chunks are fragments. Streamed tool use content blocks are sent as partial JSON strings in `content_block_delta` events, so a single fragment is not meant to be parsed alone. Your client should do three things:

1. Accumulate the partial strings from each `content_block_delta` event.
2. Wait for the `content_block_stop` event.
3. Parse the complete JSON at that point, using Pydantic or the SDK helpers.

A reference answer in the evaluation of the Claude Cookbook's retrieval augmented generation guide, published July 2, 2024, described this procedure.